`client.beta().organization().webhooks()` is the Anthropic Rust SDK's beta resource for organization webhook endpoints. Every one of its requests goes to `/v1/organizations/webhooks` or a path beneath it. The resource offers six methods: `create`, `retrieve`, `update`, `list`, `delete` and `regenerate_signing_secret`. Each method takes its own params type, such as `WebhookCreateParams` for `create`, and is awaited for its result.

```rust
let webhooks = client.beta().organization().webhooks();
// methods: create, retrieve, update, list, delete, regenerate_signing_secret
```